**Q: I'm coming from equity research and wondering why an acquisition profile bothers with R&D intensity and FCF conversion. What's S&P Global's reasoning in the Corp Dev tear sheet?**

The Corporate Development (Corp Dev) reference in S&P Global's tear-sheet skill gives each metric a specific reading. R&D intensity, which the Financial Summary shows as R&D as % of Revenue, signals how much of the target's value is in intellectual property (IP) versus services. FCF conversion, shown as free cash flow divided by EBITDA, signals integration complexity; the reference's reasoning is that high-capex businesses are harder to integrate. Both rows fit the added emphasis on R&D and capital efficiency that sets this 3-year table apart from the skill's similar IB/M&A version.